**When Claude Desktop changes what git trusts**

For git plugin marketplaces, Claude Desktop on 3P narrows git's trusted certificate authorities in two cases and otherwise, for instance where git relies on the Windows or Linux certificate store, changes nothing. In both cases it gives git a copy of a certificate file with the authorities it distrusts removed. One case is Apple's git on macOS, where the default certificate file is copied, although certificates trusted by macOS itself are still accepted. The other is a certificate file named in the system-level setting `http.sslCAInfo`.